**Why a repository removed from a Claude Tag Bundle has no name in the feed**

An Activity Feed event for a Claude Tag Bundle may identify a removed repository by GitHub ID alone. That happens if your organization uses a customer-managed encryption key, might use one, or couldn't be checked for one. It also happens when your organization stores data outside the US and the change went through the Claude Tag API, a beta for Claude Enterprise organizations. Names that do appear may be stale, so match on ID fields such as `repo_ids_removed` when processing `github_access_changes` in `ccr_agent_proxy_profile_updated`.